Knowing whether an agent's commits were really saved means inspecting the target branch on your Git host. With self-hosted Claude Managed Agents, a push that the host turned down may still be logged by your server with an `outcome` of `ok` on the `git push ref` line, so that log entry can't replace the check on the host.